A knee in the score curve is a bend in the plot of eval score against effort level, and endpoint sampling (running a Claude model only at the extremes of its effort range) can fail to see it. One measured curve had such a knee. Effort curves are specific to each model family, so a shape found on one family says little about another, and they are not always monotonic: in one measured family, medium effort beat high effort.